**Strict host rules versus URL patterns in agent search**

A developer who wants strict host matching for an agent's searches should list plain hostnames such as `example.com`. Once a path is appended, the search provider treats it as a URL pattern rather than a strict host rule. Claude Managed Agents (beta header `managed-agents-2026-04-01`) does permit such a value, for instance `example.com/blog`, provided the path has no space, `?`, `#`, `$`, `,`, `|`, `^` or `!`. This appended part is called a path suffix. It is valid in the domain lists of `web_search` and invalid in those of `web_fetch`.